Attorneys give better answers when they know what a question is testing, according to Anthropic's employment-legal plugin. For that reason, Claude is instructed to give a brief explanation of why it is asking when it opens intake on a proposed worker arrangement. The questions go out together in one block instead of one by one, the analysis holds until responses come back, and unanswered items are recorded as gaps because they affect the result. These instructions make up Step 1, information gathering, of the plugin's worker-classification skill in the claude-for-legal repository.